Google Calendar is a listing in the Claude marketplace, found at claude.com/marketplace/plugins/google-calendar. It connects a user's Google Calendar to Claude so that the user can view their schedule, manage events and coordinate meetings. The listing's tagline is "Manage your schedule and coordinate meetings effortlessly". A user adds it by selecting the button labeled "Add to Claude", which opens in a new tab.